"But I wrote it down," says Rafael, a freelance developer. His project's `CLAUDE.md` states plainly that deploying to staging is fine, yet Claude Code still blocked the deploy with a bracketed policy name.

The block comes from the classifier that auto mode uses to check tool calls in place of routine permission prompts. That classifier might not count a project's `CLAUDE.md`, or auto memory, as his approval. Rafael should add an `autoMode.allow` entry anyway, describing the action in settings that the classifier reads, usually `~/.claude/settings.json`:

```json
{
  "autoMode": {
    "allow": [
      "$defaults",
      "Deploying `my-app` to staging is allowed"
    ]
  }
}
```

He leaves `"$defaults"` in the list so the built-in rules stay in place, then asks Claude to retry the deploy so the classifier checks it again.